A marketing coordinator at a bakery chain retouches photos in one app, cuts short videos in a second and lays out social posts in a third, all from the same vendor. He asks whether Claude would reach only one of them. The Adobe for creativity connector for Claude spans several: the Claude changelog says it offers more than 50 tools across Creative Cloud apps, including Photoshop, Premiere, and Express.

A connector links Claude to software a person already makes things in. Here one connector covers multiple Adobe applications, and the three named apps are given as examples of those included. The figure of more than 50 counts tools, not apps. The coordinator adds the Adobe connector from Claude's connector directory, where the changelog's image shows Adobe ready to add.